A logistics software vendor runs its shipment-tracking assistant with Claude on Amazon Bedrock. A teammate has written up a checklist that covers accepting terms in the Verification Portal, finding a **Configure** button in the Claude Console, and connecting a bucket there. The vendor hopes to reuse it to pass Anthropic's safeguards on to its shipping customers.

That checklist describes how an organization gets ready to offer Enterprise Frontier Safeguards (EFS) on Claude Platform. Amazon Bedrock has its own procedure, titled "Offer Enterprise Frontier Safeguards on Amazon Bedrock", and the vendor should follow it instead of the Claude Platform steps. A company whose traffic runs on a platform other than these two starts by checking EFS availability for that platform.